**Will my worker pick up new MCP tools mid-session?**

*I added a tool to our internal MCP server while an agent session was running, and the agent never saw it. I assumed MCP tools get discovered live. My self-hosted sandbox worker wraps the server as custom tools in Claude Managed Agents.*

That assumption doesn't hold for this setup. In Claude Managed Agents (beta), wrapped MCP tools are declared, not discovered at runtime. Wrapping means your worker acts as the MCP client and each server tool is a `custom` entry in the agent's `tools`. The worker asks the server for its tool list one time, when it starts, and it has no way to add tools to a session that is already running. Your new tool needs a declaration and a worker restart.